**Listing memory versions on Claude Platform on AWS: where does the workspace ID go? The URL has no slot for it.**

It goes in a request header. When you call the beta List Memory Versions endpoint on Claude Platform on AWS, add this line to your curl command:

```bash
-H "anthropic-workspace-id: $ANTHROPIC_AWS_WORKSPACE_ID"
```

The header name is `anthropic-workspace-id`, and its value is your workspace ID, held here in the `ANTHROPIC_AWS_WORKSPACE_ID` environment variable. The AWS URL carries only the region and the memory store ID, which is why you couldn't find a place for it. Google Cloud (Anthropic managed) handles this differently and puts the workspace ID in the URL path.